**I keep seeing "Precognition" mentioned in connection with Anthropic's prompt tutorial. Where does that fit, and what's around it?**

Precognition is the title of Chapter 6 of Anthropic's Prompt Engineering Interactive Tutorial, and it refers to Thinking Step by Step. It belongs to the Intermediate level, which spans four chapters. Chapter 4 is Separating Data from Instructions, and Chapter 5 is Formatting Output & Speaking for Claude. Chapter 6, Precognition (Thinking Step by Step), comes next, and Chapter 7, Using Examples, ends the level. The tutorial lives in the anthropics/courses GitHub repository, and each of these chapters has a lesson with exercises.